A price-comparison service submits tens of thousands of requests at once, each asking Claude to look up a gadget online. Fearing that the flood will use up the organization's search allowance, the developer starts designing a custom delay-and-retry layer.

Claude's Message Batches API makes that layer unnecessary for search throttling. The batch worker, which processes the requests asynchronously, throttles the `web_search` server tool for each organization. This keeps highly concurrent batch processing from exhausting the organization's web-search rate limit. The batch retries throttled requests automatically, with no handling required from the developer.

The tradeoff is time: very large web-search batches might take longer to complete. The developer should leave slack in the schedule and poll until the batch's `processing_status` is `ended` before reading results, for example with `client.messages.batches.retrieve` in the Python SDK.